**Getting the message ID and input token count before any text arrives**

Some clients want to record which message they are receiving, and how many input tokens it used, before the first word of the reply shows up. A Claude Messages API stream supplies this immediately. The very first event holds a `Message` object with `id`, `role`, `model` and a `usage` value such as `{"input_tokens": 25, "output_tokens": 1}`. The reply itself is not there yet: `content` is `[]`, with `stop_reason` and `stop_sequence` both `null`. That first event is named `message_start`.